# Pairing session: guests and reply mode in a Go service for Claude Tag

Two engineers at a Claude Enterprise organization, the only kind that can use the beta Claude Tag API, are adding a reset button to their admin tool.

**Priya:** The button should return a channel's guest handling to whatever the workspace uses. Do I just drop the field?

**Marco:** Dropping it does nothing. A setting left out of `settings` is unchanged. To clear it so that the channel inherits again, send `null`:

```json
{
  "settings": {
    "guest_policy": null
  }
}
```

**Priya:** And what applies after that?

**Marco:** The nearest level that stores a guest policy object, so the workspace first and then our Slack defaults. If neither does, it's `{"type": "restrict"}`. That policy decides what Claude does while a Slack guest is in the channel.

**Priya:** I'll reuse the same logic for the reply mode.

**Marco:** Don't. `reply_mode` takes a reply mode object and controls how Claude takes part in the channel, but it isn't inherited. Only the channel's own value counts, and it's `null` when the channel stores none. It also has its own rules for clearing, as does a restricted pool in `environment_id`, so both need separate handling.

**Priya:** So the button can't be labeled "use the workspace's reply mode".

**Marco:** Right, nothing comes down from the workspace for that one.

**Priya:** What are the names in the Go SDK?

**Marco:** `GuestPolicy` and `ReplyMode`, inside `Settings`. The others are `Enabled`, `Instructions`, `Model` and `EnvironmentID`, and C# matches Go. If the Java or PHP team ports this, they write `guestPolicy` and `replyMode`, plus `environmentId` in Java and `environmentID` in PHP.